Downtime minutes and event counts alone amount to a spreadsheet or pivot table. What turns a ranking of assets into a recommendation is a cause that keeps appearing in close-out notes, such as coupling alignment being mentioned in four of six notes for a spindle motor with 412 minutes and 6 events. That is the reasoning of the Claude for Manufacturing plugin's breakdown-diagnosis skill, whose bad actor mode treats the close-out-notes theme as the differentiated column of its ranking.